**One script that knows why it was started**

Rafael supports a university research lab and prefers to keep a single shell script for both installing tools and clearing old files. Attached to Claude Code's `Setup` hook event, the script has to find out which job was requested, and he had considered inventing his own environment variable for it.

Claude Code already supplies the answer. A command hook receives JSON about the event on stdin, and for `Setup` that JSON has a `trigger` field in addition to the common input fields:

```json
{
  "session_id": "abc123",
  "transcript_path": "/Users/.../.claude/projects/.../00893aaf-19fa-41d2-8238-13269b9b3ca0.jsonl",
  "cwd": "/Users/...",
  "hook_event_name": "Setup",
  "trigger": "init"
}
```

The value of `trigger` is either `"init"` or `"maintenance"`. Rafael's script parses stdin, installs tools for the first value, and clears old files for the second.